**What happens if one of my marketplace entries is invalid in the middle of a move? Do users lose their plugins?**

No, they keep them. Suppose you're moving a plugin marketplace to a new source in Claude Desktop on 3P with `expectedName`, and the app drops an entry in `allowedPluginMarketplaces` as invalid. The move is put on hold until you correct that entry, and in the meantime plugins already installed from the old source go on loading.

A different case is a device that can't fetch the new source or rejects it. There, the marketplace's plugins stop loading on that device until it fetches the new source, and the **Plugins** page explains why in a banner.